An ingestion check that rejects every record older than the enablement date could wrongly discard valid data from the Compliance API Activity Feed on Claude Platform. Most activity is recorded only from the time the Compliance API is first enabled, with no backfill. Yet one kind of event is logged even when the API is turned off, provided the organization is enrolled in the matching program, and such events may predate enablement. They are Access Transparency events.